Some requests that Claude declines are still billed, which matters when measuring cost per classification for ticket routing. Anthropic's Python evaluation function accounts for this by keeping token counts for declined tickets as well as classified ones. It captures the counts first and tests `stop_reason` second, so the refusal path can still return the value of `message.usage`:

```python
usage = message.usage
if message.stop_reason == "refusal":
    return "", "", False, usage
```